**Q: Twenty years in trademark practice here. My understanding is that Anthropic's ip-legal clearance skill goes through the confusion factors but leaves the call to counsel. Accurate?**

That's accurate. The `clearance` skill in the `ip-legal` plugin of anthropics/claude-for-legal tells Claude to walk the likelihood-of-confusion factors of the applicable circuit, whether du Pont, Polaroid, Sleekcraft or another test. The instruction for that step is "Flag each; never conclude." The skill also states that it never concludes "not confusingly similar," and that it never concludes a mark is clear. Where something is uncertain, Claude is told to flag the issue so that the attorney decides. You would receive a factor-by-factor set of flags in a triage memo, with the judgment left to you.